Inclusion checking in the Access Transparency transparency log (beta) applies to each new Access Transparency event the Activity Feed serves. The procedure per event:

1. Rebuild every candidate leaf, one per applicable leaf version.
2. Hash each as `SHA-256(0x00 || entry)`.
3. Fetch the event's inclusion proof.
4. Walk the audit path from each leaf hash, at the event's index, up to the checkpoint's root hash.

A single candidate reproducing the root verifies the event. When none does, the event you were served differs from the one the log committed.